### Before I file the access request: which key should I ask for?

*The integration I'm scoping will pull session data, user lists and organization settings from the Compliance API. Getting a Console Admin API key would be quicker for me. Is it enough?*

Ask for a Compliance Access Key. That key type gives full Compliance API access: the Activity Feed (the log of organization events) plus chats, files, projects, sessions, users, organization metadata and organization settings. The content and directory endpoints you listed need scopes that a Console Admin API key can't carry.

Check your organization type first. A standalone Claude Console organization, meaning one with no parent organization, cannot create a Compliance Access Key, so the content endpoints aren't available to it.